Administrators can make Claude Desktop v1.49585.0 or later ignore stored passwords when connecting SSH sessions and stop offering to remember new ones. Existing saved passwords are left in place, not erased. Only managed settings can carry this control, and organizations using server-managed settings apply it twice, once there and once on the computer. The key is `disableSshSavedPasswords`, with a JSON boolean value:

```json
{ "disableSshSavedPasswords": true }
```